Sofia maintains a reporting job that sorts her company's Claude organizations into three categories and raises an error on anything else. One morning it stops at an organization whose kind is empty, and the report never goes out.

An empty kind is a legitimate result. In the response of the Compliance API's `GET /v1/compliance/organizations` endpoint, `organization_type` is `claude_enterprise` for a claude.ai organization on the Enterprise plan, `claude_team` for one on the Team plan, and `claude_platform` for a Claude Console organization. For an organization of any other kind, it is null.

Handling null fixes this failure, but Sofia should go one step further. More values can be added to `organization_type`, and clients should treat a value they don't recognize as they would null. A single fallback branch, for example an "Other" row in the report, covers both null and unfamiliar strings.